**`rbac_inclusion_enabled`**

`rbac_inclusion_enabled` is a boolean in the `inference_hooks_configuration` setting of the Compliance API's effective organization settings response (GET `/v1/compliance/organizations/{organization_id}/settings`). It reports whether Inference hooks, which ask the organization's endpoint for verdicts on prompts, inspect only members of selected custom roles. A true value has a consequence beyond roles: requests that are not tied to a member are left uninspected. Requests made with an API key are one example of such traffic.

```json
{
  "rbac_inclusion_enabled": true
}
```

This excerpt of the setting's `value` shows inspection limited to the selected roles.